**Three Go config structs, three stories for the same field**

One field changes header, one stays put, and one needed no change when the Anthropic Go SDK adopts Claude API version `2026-10-21`. The `APIKey` that stays in `X-Api-Key` belongs to `foundry.ClientConfig` (or comes from `ANTHROPIC_FOUNDRY_API_KEY`). The one that was a bearer token beforehand belongs to `bedrock.MantleClientConfig`. The one that moves to `Authorization: Bearer` is in `aws.ClientConfig` (or `ANTHROPIC_AWS_API_KEY`), and it moves together with `ANTHROPIC_API_KEY` and `option.WithAPIKey`.